**When an added claim failed an otherwise matching RAG answer**

Two points in a generated answer, about the multimodal cookbook and the API reference documentation, matched the reference answer. A third point, about a developer community, had no support in the reference, and the whole answer was marked false although nothing in it conflicted with the reference. Elsewhere in the same run, added elaboration usually passed. This uneven treatment of extra detail came from Claude 3.5 Sonnet, the LLM judge in the Claude Cookbook's RAG (Retrieval Augmented Generation) guide published July 2, 2024.